**365 days from purchase**

Recipients who set a gift aside for later have a deadline to watch: 365 days, measured from the date the sender made the purchase. That is the point at which a Claude gift subscription expires. People who can't redeem yet because they have an active iOS App Store or Google Play Store subscription are the exception, since their gift does not expire while they wait for the mobile subscription to end.